**Beta headers, illustrated with MCP tunnels on Claude Platform**

Some Claude API capabilities can be used before they join the standard API. A beta header is how a request opts in: it gives access to experimental features and new model capabilities ahead of their inclusion in the standard API. The value travels in the `anthropic-beta` header, and the Python SDK accepts it through the `betas` argument of `client.beta.messages.create`.

MCP tunnels make a useful illustration. An MCP tunnel links a Claude Platform workspace to private Model Context Protocol (MCP) servers inside your network. The feature is in research preview, offered as-is with no uptime, support or continuity commitment. A Messages API request reaches a tunneled server through the MCP connector, the mechanism that takes remote MCP server URLs in the `mcp_servers` array, and that request has to carry a beta header.

Three values are accepted:

- `mcp-client-2026-11-21`
- `mcp-client-2026-09-15`
- `mcp-client-2025-11-20`

The list is a choice between alternatives. A request meets the requirement with any single value, and it has no need to send the full set.

The requirement is also tied to one API. MCP tunnels work with both the Messages API and Claude Managed Agents, yet the Messages API is the only one named for the `mcp-client-*` headers. Managed Agents is not named for any of the three. In the Claude Console, a Managed Agents session picks up a tunneled server when you select the tunnel and fill in a **Subdomain** and a **Path**.

One similar-looking value belongs elsewhere. The Tunnels API has a separate beta, `mcp-tunnels-2026-06-22`, which is not among the three values accepted for the Messages API request.